While prototyping a recipe-scaling plugin in PHP, a developer pasted his Claude API key straight into the source file. A second contributor is joining, and he wants each machine to supply its own credentials without anyone editing code.

The standard client in the Anthropic PHP SDK finds credentials on its own, so it can be constructed with no arguments:

```php
use Anthropic\Client;

$client = new Client();
```

`new Client()` reads `ANTHROPIC_API_KEY` from the environment. It can also use another configured credential, such as a profile created with `ant auth login`. The production server can therefore set the environment variable, while the new contributor relies on an `ant auth login` profile on her laptop. The same two lines of PHP serve both setups, and the pasted key can be removed from the file.